# Structured output under streaming in the Claude Agent SDK

Structured outputs are the Claude Agent SDK feature that returns typed JSON responses from the agent. Partial message streaming is a separate feature. It is switched on with `include_partial_messages` in Python or `includePartialMessages` in TypeScript, and it makes the SDK yield raw Claude API events while text and tool calls are still being generated. Without it, the SDK yields a complete `AssistantMessage` for each non-empty content block after Claude finishes that block.

When the two features run together, the JSON does not arrive as `text_delta` chunks the way prose does. It travels as the input of a tool call named `StructuredOutput`. Tool input streams through `content_block_delta` events whose delta type is `input_json_delta`, and each delta carries a fragment of the input in its `partial_json` field. The structured answer therefore appears in the stream piece by piece, like the arguments of a `Read` or `Bash` call.

This path has a known limitation: the fragments are unvalidated. Joining them together produces a string of JSON that no validation has passed, even when that string looks finished. Only the validated result reaches `structured_output` on the final `ResultMessage`.

The same answer thus exists in two forms during one run:

| Form | Where it appears | Validated |
|---|---|---|
| Streamed chunks | `input_json_delta` deltas of the `StructuredOutput` call | No |
| Final result | `ResultMessage.structured_output` | Yes |

An application can use the first form to show progress, and it reads the second form for any logic that depends on the typed data.